**`CLAUDE_CODE_RETRY_WATCHDOG` when usage credits are exhausted**

`CLAUDE_CODE_RETRY_WATCHDOG`, set to `1`, makes Claude Code keep retrying `429` and `529` capacity errors in unattended sessions. Exhausted usage credits are an exception. On v2.1.239 or later, Claude Code stops retrying a request outside fast mode when it receives an out-of-credits `429` that has no `anthropic-ratelimit-unified-overage-status` header and no `anthropic-ratelimit-unified-representative-claim` header. That combination of status code and missing headers is what counts as exhausted credits.